# Lesson: reading values from Claude structured outputs

Suppose you export meeting records to a spreadsheet. Claude fills in a JSON object under structured outputs, the Claude API feature that holds a response to your JSON Schema, and your exporter writes the first value to column A, the second to column B, and so on. That exporter depends on position, and position is only partly guaranteed.

| Case | Order you get |
| --- | --- |
| Required properties in JSON outputs | The order of the schema's `properties` |
| Optional properties | Any position, with most schemas |
| Strict tool inputs (tools with `strict: true`) | Any order |

Look values up by key instead. The key set is dependable: `additionalProperties` has to be `false`, so Claude can return only the keys you listed in `properties` or as fields of the class or schema handed to the SDK.

Next, consider a meeting with no stated location. This schema covers it:

```json
{
  "type": "object",
  "properties": {
    "title": { "type": "string" },
    "date": { "type": "string", "format": "date" },
    "location": { "type": ["string", "null"] }
  },
  "required": ["title", "date", "location"],
  "additionalProperties": false
}
```

All three properties are required, and `location` accepts `null`. This pattern is good practice for avoiding lost values on any model. On Claude 5.5 and earlier models, nullable properties count toward the limit on union types, so keep count of them there.

**Exercise.** The same schema now describes the input of a strict tool. Can the exporter assume that `title` arrives first?

**Answer.** No. Properties of a strict tool input can appear in any order, required or not. Read `title`, `date`, and `location` by name.